# How to audit and trim a session's attachments from any SDK

A session in Claude Managed Agents (beta, header `managed-agents-2026-04-01`) holds mounted files as *resources*, and you can inspect or remove them while it runs. Assume a Python service created a session with this array, one entry per file out of a possible 500:

```python
resources = [
    {"type": "file", "file_id": "file_abc123", "mount_path": "/data.csv"},
    {"type": "file", "file_id": "file_def456", "mount_path": "/config.json"},
    {"type": "file", "file_id": "file_ghi789", "mount_path": "/src/main.py"},
]
```

**Step 1: see what is attached.** Send `GET /v1/sessions/{session_id}/resources`:

```python
listed = client.beta.sessions.resources.list(session.id)
for entry in listed.data:
    print(entry.id, entry.type)
```

TypeScript and Ruby use the same method name. A Go or C# tool calls `client.Beta.Sessions.Resources.List()`, a Java or Rust tool calls `client.beta().sessions().resources().list()`, and PHP code calls `$client->beta->sessions->resources->list()`. From a terminal, run `ant beta:sessions:resources list`.

**Step 2: remove a file.** Send `DELETE /v1/sessions/{session_id}/resources/{resource_id}` with the ID of the resource. Here `resource` stands for the entry you chose to drop:

```python
client.beta.sessions.resources.delete(resource.id, session_id=session.id)
```

Watch the argument order in Python: listing takes the session ID positionally, but deleting takes the resource ID positionally and the session as the `session_id` keyword.

The delete method keeps the name `client.beta.sessions.resources.delete()` in TypeScript and Ruby. It becomes `client.Beta.Sessions.Resources.Delete()` in Go and C#, `client.beta().sessions().resources().delete()` in Java and Rust, and `$client->beta->sessions->resources->delete()` in PHP.